**`input_json` events for reacting, the SDK for assembling (Python)**

`input_json` is the event type that the Anthropic Python SDK's message stream emits for a fragment of Claude's tool input. Handling it lets an application react to each fragment on arrival. Assembly is a separate concern that can stay with the SDK's accumulator helper, so this loop never concatenates anything. Here `stream` comes from `client.messages.stream(...)`:

```python
for event in stream:
    if event.type == "input_json":
        print(event.partial_json, end="", flush=True)
final_message = stream.get_final_message()

for block in final_message.content:
    if block.type == "tool_use":
        print(block.input)
```